Claude for Teachers, the free Anthropic offering for US K-12 educators and districts, has model training turned off by default for every verified educator account. Anthropic presents this setting as part of how the product protects student data and sums it up with the lines "Your data doesn't train our models" and "Your conversations stay yours."